**Q: I'm fairly new to the Claude API and building my own agent loop. How do I turn on the thing where only new messages get sent each turn?**

That feature is message threads, in public beta as of Anthropic's November 2, 2026 announcement. Two additions to your requests enable it: the `thread` parameter and the beta header `message-threads-2026-08-12`. Both are needed for your own API calls. Once you use them, your opening request includes the complete conversation and starts the thread, and every request after it sends only the new messages together with the ID of the previous response. Note that the date inside the header name, 2026-08-12, differs from the announcement date.